**We'd like a chat notification whenever a deployment gets paused, plus one per scheduled run. Two separate mechanisms?**

Webhooks cover both. For scheduled deployments in Claude Managed Agents (beta), there are two groups of webhook events. Deployment events report lifecycle changes such as a deployment being paused, unpaused or archived. Deployment run events report the outcome of each scheduled run, where a run is the record of one attempt to start a session.

For the per-run message, read `data.id` from the `deployment_run` webhook event. That value is the run ID. Put it into `GET /v1/deployment_runs/{deployment_run_id}` to retrieve the run, which contains a `session_id` on success or an `error` with a `type` on failure.